**Seeing which files a Bash command changed**

After a shell command run through the Bash tool modifies a Git repository, a hook may want to know which files were touched. Claude Code v2.1.269 or later can record those changes, as a best-effort public beta, when its settings and permission mode have recording active. Git-ignored files and anything in a submodule stay off the list, and no diff exists for a command that was read-only or ran in the background. A `PostToolUse` hook finds the recorded changes in `tool_response.bashEditDiff`.